The routing rule in a concert-ticketing company's transcript collector seemed sensible: anything running on our own hardware is local, and anything else is remote. Then two cases came up. Staff start Claude Tag sessions in Slack that run on the company's self-hosted runner pool, and one team has moved to the new projects experience.

The Compliance API classifies both as remote. Claude Tag sessions started in Slack are remote sessions. Remote sessions run in the cloud in Anthropic-managed environments, and Claude Tag sessions can also run on a self-hosted runner pool without changing family. Sessions in the new projects experience are remote sessions as well, wherever they run.

The collector should therefore fetch both from the remote session endpoints instead of sorting by hardware. Those endpoints serve Claude Enterprise data only, need a Compliance Access Key with the relevant scope, and carry a second request budget.